The voice kiosk for a museum's dinosaur hall runs only on the hardware in the gallery, three hours from the developer's desk. She wants to know how long its typical Claude API request takes and was about to write a throwaway timing script.

The claude-api skill already includes one. `shared/latency-optimization/latency_probe.py`, called the probe, times one request shape without running the application. Instructions for running it are in `shared/latency-optimization/measuring.md`, under the heading "The probe - timing one request shape".

The rules of the skill's `latency-optimize` workflow still apply. Nothing billed runs without her yes. A change is timed beside the current setup in the same run and from the same client, because latency varies with traffic load and time of day. Without an eval, the project's test of answer quality, timings are labeled "quality not checked".